**Q: I run a small study-notes app that calls the Claude API, and I pay the bill myself. How do I tell whether Claude Platform OAuth is something I should adopt?**

Ask two questions about users who already use Claude. Would you like them to join your app without inventing another password? Would you like their organization, not yours, to pay for their usage? A yes to the first points to Signing in with Claude, and a yes to the second points to Linked billing. Both run on Claude Platform OAuth, which is a Beta Service that can change and might not be suitable for production.

If both answers are no, skip it. An app that calls Claude with its own organization's credentials, as yours does today, doesn't need an OAuth app at all.